`server_tools.supported` in the Claude Models API is `true` when a model accepts at least one of two tools, web search or code execution. Each tool has its own flag as well:

```
server_tools.web_search.supported
server_tools.code_execution.supported
```

A flag is `true` if the model accepts at least one version of that tool, which may not be every version. Other server tools, web fetch for example, fall outside `server_tools`. A supported tool can still fail because of organization settings, as when an administrator disables web search.